Five Claude models were named as supported when Anthropic announced that its computer use tool was generally available. Four of them carry the version number 5: Claude Fable 5, Claude Mythos 5, Claude Opus 5 and Claude Sonnet 5. The fifth is Claude Opus 4.8. At the time of that announcement, each of these models could be used on the Claude API with the new toolset, `computer_toolset_20260801`.